Reviewing a teammate's work, a backend developer named Farah opens a newly generated file for a chat button in Anthropic's email-agent demo, part of the claude-agent-sdk-demos repository. She wants a checklist for judging whether it is complete.

The demo's action-creator skill says an action file, created with the Write tool in `agent/custom_scripts/actions/`, should contain five things:

- proper imports from "../types"
- a user-specific config, not a generic one
- a parameter schema with all required fields
- a handler with error handling
- clear success/failure messages

The config is the exported `config` object holding the template's metadata and `parameterSchema`, and the handler is the exported function that executes the operation. The import line Farah should find is:

```typescript
import type { ActionTemplate, ActionContext, ActionResult } from "../types";
```

If the config describes a generic task such as forwarding any email to anyone, it misses the second item and should be rewritten around the user's real team or vendor.